**Fetching the full 30 days of Claude for Government compliance events**

A script that wants everything available, with no start time to calculate, can omit the lower time bound from its request and get coverage of the whole 30-day period that is served. This became possible in Claude for Government with release 2026.11.19.1, which dropped the requirement for that bound. The interface concerned is the Compliance API, and omitting the bound does not reach beyond the 30 days it serves.